When sets of changes are switched on together and tried on the best model, effort and thinking settings for a Claude API workload, some candidates may be dropped and others left out. The measured latency search's report accounts for them: what the first pass over the eval tasks dropped, on what number, and what was left out. That account goes beyond the standard latency-optimization report and carries the title "combinations by configurations".